**Worked example: a pulmonary note in clinical-note-extract**

Consider an illustrative clinic note processed by the clinical-note-extract skill from Anthropic's anthropics/healthcare repository. Under an Assessment/Plan header it reads: "Pre-bronchodilator FEV1 58% predicted, post-bronchodilator FEV1 64% predicted. HbA1c 68%." The schema asks for FEV1 % predicted, with the `description` "post-bronchodilator", and for HbA1c, and neither field sets a `range`.

FEV1 has two conflicting candidates. The `description` selects the post-bronchodilator reading, so Step 2 (Extract) emits 64. The `span` is verbatim text such as "post-bronchodilator FEV1 64% predicted", long enough to be unambiguous; `location` is Assessment/Plan; and `unit` is copied as the note wrote it (it would be null had the note stated none). Without a deciding description, the skill would have emitted the most recent or most specific value and added a `flag` carrying both spans.

Because the schema omits `range`, the skill's default plausibility ranges apply. These are sanity bounds, not normal ranges. FEV1, FVC and DLCO % predicted each have bounds of 5 to 150%, so 64 passes. The eGFR bounds, not needed here, are 1 to 200 mL/min/1.73m².

HbA1c has bounds of 3 to 20%, and 68 falls outside them. The skill treats such a value as almost certainly a unit or transcription error, to be flagged and not dropped. Claude is also told not to repair it from training knowledge: the note is the only source of truth, a medically wrong statement is extracted as written, and anything the note omits is `null`.